Which Claude Code plugins a user has installed and enabled makes up that user's plugin selections, and the Compliance API feed (`GET /v1/compliance/activities`) logs updates to them on Anthropic servers. Adding a selection or changing its enabled state counts toward `keys_written_count`, while removing one counts toward `keys_deleted_count`. Removing every plugin selection in a single request makes `deleted_all` true. The activity that reports this is `ClaudeCodeUserPluginsUpdated`, identified in the feed by the `type` value `claude_code_user_plugins_updated`.